A backend developer at a logistics company has a Bundle already created in her organization's Claude Tag resources and wants a script that makes it usable in Slack. Claude Tag's beta Attach Bundle endpoint in the Claude API does this. She sends a `POST` request to `/v1/organizations/claude_tag/bundles/{bundle_id}/targets`, putting the Bundle's identifier, which starts with `capp_`, in the path where `bundle_id` goes. The request body names the destination, either one Slack channel or one Slack workspace, and that destination has to be set up already. A successful call returns a Bundle Target, the record of that Bundle being attached to that place.

```
POST /v1/organizations/claude_tag/bundles/{bundle_id}/targets
```